A podcast hosting company runs on AWS, and its show-notes agents live on a self-hosted Claude Managed Agents server. The developer wants the keys those agents use to sit alongside the company's other secrets in AWS Secrets Manager, and not in the server's database, where they go by default.

A `secret_store` section in the server's settings file does this for vault credentials, the credentials stored in Managed Agents vaults. The AWS block has three fields:

```yaml
secret_store:
  type: aws_secrets_manager
  region: us-east-1
  prefix: cma-server/prod/
```

`type` selects AWS Secrets Manager, `region` gives the AWS region, and `prefix` is the name prefix reserved for the server. Each new credential's secret is written under `cma-server/prod/`, and the database keeps a reference. The values should be chosen once: after a change to `type`, `region` or `prefix`, the server no longer finds secrets that it wrote earlier until the old values are restored.